**`Request timed out` from `app.downloadFile`**

`Request timed out` in an error message from `app.downloadFile` means that the MCP Apps SDK gave up waiting for a result, which happens after 60 seconds by default. The method, available in `@modelcontextprotocol/ext-apps` 1.1.2 or later, lets an MCP App (an MCP server's interactive UI in Claude) save a file after the user confirms in the **Download file** dialog. The limit belongs to the SDK: Claude puts no time limit on that dialog, which can stay open with a working **Download** button afterward.